# Handoff Note: What Our Three Request Variants Do on the Claude Messages API

You are inheriting the preserved-thinking tests, which send raw HTTP to `POST /v1/messages`. Preserved thinking is the check, on models such as Claude Fable 5.1, that a replayed `thinking` block still matches the system prompt, tools and messages that preceded it. The controls are in beta, and three combinations come up.

**Field only.** Sending `thinking.block_binding` with no beta header currently returns a 400 whose message ends in `block_binding: Extra inputs are not permitted`. Do not log it as a detected break, because it does not mean the check ran.

**Header only.** With `anthropic-beta: thinking-binding-controls-2026-08-01` and no `block_binding`, enforcement is not turned on and the model's input is unchanged. If the request gets no error, the API records the check and lists every failing block as a `thinking_mismatch_allowed` entry in the response's `input_transformations` array.

**Header and field.** `prefix_mismatch_behavior` is the per-request opt-in. Set it explicitly to `"error"` or `"drop_block"` with the header present, and enforcement applies to that request and the report is added to the response. Our measurement call looks like this:

```http
POST /v1/messages
anthropic-beta: thinking-binding-controls-2026-08-01

{"model": "<the target model>", "max_tokens": 4096,
 "thinking": {"type": "adaptive", "block_binding": {"prefix_mismatch_behavior": "drop_block"}},
 "system": ..., "tools": [...],
 "messages": [ ...the full history with thinking blocks replayed verbatim... ]}
```

Send the whole history, and leave its thinking blocks exactly as they were returned. Under `"drop_block"` the reasoning after an edit is lost, and under `"error"` the request fails.